**The three components of a Claude Code channel reply tool**

A reply tool, the MCP tool through which Claude sends messages back over a two-way Claude Code channel (research preview), is made of three parts:

1. A `tools: {}` entry among the capabilities in the `Server` constructor, which lets Claude Code discover the tool.
2. Tool handlers, which define the schema and implement the send logic.
3. An `instructions` string, also in the `Server` constructor, which tells Claude when and how to call the tool.

Parts 1 and 3 look like this in TypeScript:

```ts
capabilities: { experimental: { 'claude/channel': {} }, tools: {} },
instructions: 'Messages arrive as <channel source="your-channel" ...>. Reply with the reply tool.',
```